**Designing the record for a running job**

Noor is sketching the status record for slow video transcodes on her Model Context Protocol (MCP) server and has been inventing field names like `jobNo` and `state`.

The MCP Tasks extension in SEP-2663 (created 2026-04-27) already defines this record. A `Task` carries operational metadata about ongoing work:

```typescript
interface Task {
  taskId: string;
  status: "working" | "input_required" | "completed" | "cancelled" | "failed";
  statusMessage?: string;
  createdAt: string;
  lastUpdatedAt: string;
  ttlMs: number | null;
  pollIntervalMs?: number;
}
```

Five fields are required: `taskId`, a stable identifier; `status`, one of the five values shown; `createdAt` and `lastUpdatedAt`, both ISO 8601 timestamps; and `ttlMs`, the time-to-live. The `statusMessage` and `pollIntervalMs` fields are optional. Noor maps her transcoder's states onto those five statuses. SEP-2663 is a historical record, and the current MCP specification is authoritative.